A maintainer has merged a bug fix and needs to ship a new version to npm. He also fears publishing under the wrong version number.

QuickDesign CLI releases are automated by GitHub Actions in `.github/workflows/publish.yml`, where a tag push to `main` triggers `npm publish`. He bumps, tags and commits with `npm version`, then pushes; CI runs the build and publish. A dry run is also available.

```bash
npm version patch        # or: minor / major
git push --follow-tags

gh workflow run publish.yml -f dry_run=true
```

Before publishing, the workflow verifies that the git tag matches `package.json#version`. A `v0.1.2` tag with `0.1.1` in `package.json`, for example, fails loudly rather than mis-tagging the release.